An export loop that quits at the first page with fewer messages than requested can lose the rest of a cloud session's conversation. In the Compliance API for Claude Enterprise, responses have a size limit, and reaching it shortens a page while more messages are still waiting. This can happen at the default of 100 messages per page or with `limit` raised to its maximum of 1,000. The remote session messages endpoint pages the way the remote session list does, through the `page` parameter, and the signal to stop is `next_page` coming back as `null`.